A ceramics seller keeps her shop on Shopify and her books in QuickBooks, but she tracks wholesale orders in a spreadsheet and receives supplier quotes as email attachments. She wonders whether an AI assistant is any use when half of her records live outside an app.

Claude for small business, Anthropic's offering of ready-to-run workflows for owners, covers both halves. It connects to Intuit QuickBooks, HubSpot, Shopify, Stripe, Gusto, Canva and 25 more tools, so her shop and her accounting can be linked directly. A connection is not required, however. Every workflow also runs from a spreadsheet, a PDF or a forwarded email, so she can hand over the wholesale sheet or forward a supplier's message instead. Anthropic says the workflows get better as more tools are connected, and she can begin with one tool and add others later.